**Q: My Claude Managed Agents agent kicks off a deploy that takes several minutes and goes silent the whole time. I wanted it to write the release note while it waits. Is there any way around this?**

That silence is the default behavior. An ordinary tool call holds up the agent until the result comes back, so during the deploy it can neither answer you nor draft anything. The feature you want is async tools, a beta in Claude Managed Agents available on select models. With async tools turned on for the session, the agent keeps working and responds to your messages while its tool calls run. In your case, the deploy would continue in the background while the agent drafts the release note or replies to a follow-up message.